**Worked Example: Connected Tools in Action at Cyera**

Cyera, a cybersecurity company, wired 40 tools into Claude Cowork, with Slack, Salesforce, Asana, Google Drive and Notion among them. It added MCP servers built in-house, numbered at seven in the summary of Anthropic's case study and at "four or five" in an executive's quote from the same study. The result made a single agent the front door to company systems. Two cases show how staff put Claude to work.

**Case one: filling a New York event.** Cyera's marketing team runs more than 1,000 events a year, from CISO dinners to DataSecAI gatherings. Before an event in New York, the team used Cowork in three moves:

1. It queried Salesforce for every opportunity and contact in the tri-state area.
2. It built a list of 3,500 people matching the target demographic.
3. It reached out to every salesperson and their manager.

The case study reports that registrations rose from 105 to more than 400 overnight.

**Case two: answering employee questions.** Questions about Claude arrive in an internal channel called Ask Claude. Handling them once took five or six hours of triage a day. The automated version works as follows:

1. A scheduled task looks at the channel about every 30 minutes.
2. It reads new messages against Cyera's knowledge bases and past answers.
3. It drafts replies, which the channel's owner reviews.

Daily triage now takes roughly 30 minutes. The second case displays the pattern that the case study attributes to Cyera's workflows generally, in which an agent handles the repetitive first pass and a person reviews the output before anything ships.